One chart every 200–300 words is the visual density that Anthropic's initiating-coverage skill sets for its equity research report. Task 5 will embed every chart that Task 4 created, whether that is 25, 35 or a number in between. The skill, part of the equity-research plugin in the financial-services repository, states this at the very end of `chart_index.txt`: "NOTE: Task 5 will embed ALL charts created (25-35) throughout the report for visual density (1 chart every 200-300 words)."